Property listings at a lettings agency are drafted by an agent with a per-session spending limit. The developer has two changes in mind: switch to a model ID that the company defined itself, and make slow sessions count as more expensive.

On a self-hosted Claude Managed Agents server, session budgets are calculated from the server's prices. By default these are Anthropic's list prices as of the release that you installed.

Both planned changes go beyond the defaults. Using a budget with your own model ID requires you to set your own prices, and so does counting running time in a budget. The developer should set prices on the server before relying on the budget in either case. Without those two needs, budgets can use the default prices.